**My understanding is the action items in the prep doc are only a draft, and I shouldn't send parts of it straight to a client. Have I got that right?**

You have, on both counts. The Claude for Financial Advisors pre-meeting template closes with an Action Items table headed "draft — confirm in meeting". Its columns are number, action, owner and due. Below the table is a footer: "Prepared with Claude for Financial Advisors. For internal use; run client-facing excerpts through /compliance before sharing." The document as a whole is therefore meant for internal use, and any excerpt intended for a client should go through `/compliance` first.